**A server that ignores files can still pass the Inference hooks test**

An AI security server with no logic for uploaded files, or one that rejects large request bodies, may still hand back a valid verdict during setup of Claude Enterprise Inference hooks. The trial carries a synthetic prompt only. A file frame, the request type behind file checks (in beta), is never part of it, so neither weakness is exercised. Treat a pass from **Test connection** as evidence that the server responded to a prompt.